**Timeline of a batch run in the `seo-ai-visibility` catalog refresh**

The `seo-ai-visibility` skill in Anthropic's Small Business plugin directs Claude through a fixed sequence when applying rewritten product copy to a store.

**Ranking.** Products are sorted by units sold or revenue over the last 90 days, not by how poorly they scored, and Claude says that it is doing this. The owner's approval attention should not go to an item that sells one unit a year.

**Before the first batch.** Claude shows three full before-and-after examples and gets agreement on the pattern. Correcting the approach on three products costs nothing, whereas a pattern that looked fine on three samples and is wrong across 400 products means "a very long afternoon of undo."

**Before the first write.** The current values are saved to a CSV file. This rule has no exception.

**At each batch.** Changes go out 20 to 25 products at a time, and every batch needs its own yes. The skill's sample prompt looks like this:

```
Batch 3 of 17 — products 51-75, ranked by 90-day revenue

Changing:  25 titles, 25 descriptions, 61 alt texts, 25 SEO descriptions
Sample:    <3 full before-and-after pairs>
Not touching: prices, inventory, variants, collections, publish status
Reversible: Yes — original values saved to catalog-backup-2026-07-27.csv

Apply these 25?
```

Price, inventory, variants and publish status are never changed, because the skill edits how products are described and nothing else.

**During the writes.** The run stops at the first surprise. If a write errors, or a field returns with a value different from the one sent, Claude halts and reports without moving on to the remaining batches.

**After each batch.** Claude reports which products were applied, skipped and failed, listing them by name.